**Reading a deployment with a gcloud access token**

An access token printed by `gcloud auth application-default print-access-token` authenticates the request below, which fetches one deployment from the Claude Managed Agents beta. A deployment binds an agent to an environment, credentials, initial events and an optional schedule. The URL itself carries the project, the `global` location and the workspace ID.

```bash
curl https://claude.googleapis.com/v1/projects/$ANTHROPIC_GOOGLE_CLOUD_PROJECT/locations/global/workspaces/$ANTHROPIC_GOOGLE_CLOUD_WORKSPACE_ID/invoke/v1/deployments/$DEPLOYMENT_ID \
    -H 'anthropic-version: 2026-10-21' \
    -H 'anthropic-beta: managed-agents-2026-04-01' \
    -H "Authorization: Bearer $(gcloud auth application-default print-access-token)"
```

That command is the Google Cloud (Anthropic managed) form of Get Deployment.